Code that signs out Claude Enterprise members may need to tell "this person is the primary owner" apart from "this organization can't use the endpoint." Both come back as 400 from the Admin API's beta `POST /v1/organizations/users/{user_id}/sign_out`, so the status alone won't separate them. The response follows the standard Claude API error shape, and `error.details.error_code` holds the answer. An organization without access sees `organization_not_enrolled_in_beta`. A request aimed at the primary owner has `error.type` set to `invalid_request_error` and the code `cannot_sign_out_primary_owner`.